A review in progress tightens the redirect URI rules for a Sign in with Claude app (beta). During it, every change to the redirect URIs, the addresses that the browser returns to after sign-in, needs the homepage on a proven domain. Each new URI must be on a proven domain too, unless it's local (`localhost`, `127.0.0.1`, or `[::1]`). URIs that are already registered need no proof.